**T2: stack buffer overflow in `parse_bravo`**

T2 appears in the refined threat model of the Claude Cookbook recipe "The vulnerability detection agent" (April 22, 2026), where claude-opus-4-7 analyzed the demo file canary.c via the Python Claude Agent SDK. `parse_bravo` copies up to n-1 bytes, the input after the prefix byte, into a 16-byte stack array. A trailing statement follows the copy:

```c
name[15]=0
```

It only truncates the printed string and does not prevent the overflow. T2 was rated critical, with exploitability depending on stack protector, PIE and ASLR in the shipped build.